**Design note: the MCP server behind our Claude plugin**

*Context.* Our Claude plugin, the package that brings our product into Claude, has to reach our inventory data. That access goes through an MCP server that we build.

*Scope of the server work.* Three tasks make up the build: implementing the server, setting up authentication for Claude's clients, and testing the server against Claude. For testing, we will add the server to Claude as a custom connector. A local MCP server can also be packaged as a desktop extension, an option we keep in mind if we later produce a local version.

*Interactive UI.* MCP Apps would let the server show interactive components in the conversation. They are optional, and we are deferring them until we want that UI.

*Tooling.* Developers on this project install Claude Code, Anthropic's command-line coding tool, because most plugin tooling lives there. It validates the plugin folder, runs evals, and loads a plugin from a local folder so it can be tried before a push. Our customers won't need Claude Code in order to use the plugin.

*Guided help.* Anthropic publishes two plugins for Claude Code that suit this work, both in the `anthropics/claude-plugins-official` repository on GitHub. The skills in `mcp-server-dev` walk Claude through building an MCP server with the developer, and the skills in `plugin-dev` do the same for building a plugin. We will use `mcp-server-dev` for the server and `plugin-dev` for the package around it.